**Hi! My agent has a slow tool, so I report it as still running and send the result afterward. On a message thread I sometimes see a 404 when I do that, even though the thread is only seconds old. Is that expected?**

It can be. Message threads (Claude API beta, `message-threads-2026-08-12` header) don't support async tools in some cases. A continue request, meaning a turn that sends only new messages and a `previous_message_id`, can return a 404 error when it contains a `tool_result` block with `status: "running"`. The same can happen when it sends a later block for such a call.

This doesn't occur in every case. If the 404 carries `thread_not_found`, send the full conversation in a new create request.